**If I turn on eager input streaming for a Claude tool, won't my function get called with half-formed garbage?**

Not with input that fails your Zod schema. Eager input streaming (`eager_input_streaming: true`) sends tool input as it is generated, but the Claude TypeScript SDK parses each input only when its content block closes. For tools defined with `betaZodTool`, the beta tool runner (`client.beta.messages.toolRunner`) then validates the input against the Zod schema and never calls `run()` when validation fails.

JSON that can't be parsed at all takes a different path: it rejects the iteration, so your `for await` loop over the runner throws and needs a try/catch.

Two limits apply. A `betaTool()` JSON-Schema tool isn't validated at runtime, so validate inside `run`. A truncated input can also pass the schema, so check each turn's `stop_reason`.